**Why deleting one long thinking block backfires**

Pruning the single largest thinking block from the middle of a history leaves a gap. On Claude Mythos 5.2, Claude Opus 5.5 and other models with preserved thinking, which validate thinking by signature, the block following that gap fails, and so does every one after it. Reordering has the same effect. Trimming from the ends is accepted by the Claude API: the oldest blocks (counted from the compaction block if there is one), the newest, or some of each, with adjacent blocks in a turn treated as one. What remains must be a contiguous window.